# Decision guide: which PreToolUse decision gets a human involved?

A Claude Code `PreToolUse` hook runs before a tool call and returns a `permissionDecision`. Choose the value by where the person is and when they can respond.

**Your own UI can supply the answer while the hook runs.** Read the tool's input from stdin, collect the answer, and return `"allow"` with the answer in `updatedInput`. The tool runs without prompting. An MCP tool that its server marks with `_meta["anthropic/requiresUserInteraction"]` is excluded: its approval prompt can't be skipped by an allowing hook, with or without `updatedInput`.

**A program runs `claude -p` as a subprocess and must pause for input.** Return `"defer"`. It suits integrations that read the JSON output, such as an Agent SDK app or a custom UI, and `AskUserQuestion` is the typical tool to defer. For a call in the main conversation of an interactive terminal session, `"defer"` falls back to the normal permission flow.

**The person should confirm in Claude Code's own prompt.** Return `"ask"`. In auto mode this normally reaches the prompt without the classifier deciding the call. Calls that Claude Code's own checks also flag, such as writes to protected paths and commands asking to run outside the sandbox, can be denied by the classifier first; an approved one normally still goes to the prompt.

**A subagent's report must be blocked.** Return `"deny"`. In auto mode, `"ask"` shows no prompt for `SubagentHandback`, the tool that delivers the report, and the call runs even if the classifier objects.

One precondition applies to `-p` runs: `AskUserQuestion` and `ExitPlanMode` need user interaction, so they are offered only when a permission host, such as an Agent SDK `canUseTool` callback or an MCP tool given with `--permission-prompt-tool`, can receive the prompt.